**Questions a Statistician Might Ask About the NIH/FDA Protocol Template**

These answers concern the NIH/FDA clinical trial protocol template used by the clinical-trial-protocol skill in Anthropic's anthropics/healthcare repository.

**Where are the analyses described?**
They go in Section 9.4 Statistical Analyses, part of Section 9 Statistical Considerations. Subsection 9.4.1 is General Approach and 9.4.2 is Analysis of the Primary Efficacy Endpoint(s).

**Which subsections follow the primary analysis?**
Seven more come after it:

- 9.4.3 Analysis of the Secondary Endpoint(s)
- 9.4.4 Safety Analyses
- 9.4.5 Baseline Descriptive Statistics
- 9.4.6 Planned Interim Analyses
- 9.4.7 Sub-Group Analyses
- 9.4.8 Tabulation of Individual participant Data
- 9.4.9 Exploratory Analyses

**Can the endpoints in the Synopsis differ from those in the body?**
The template says they should not. The primary and secondary endpoints in the Synopsis (the summary table at Section 1.1) should be the same as those contained in the body of the protocol, and the same rule covers primary and secondary objectives.

**How do those fields relate to clinicaltrials.gov?**
Endpoints align with Outcome Measures, and objectives align with Primary Purpose.

**Does Study Duration include the time spent on analysis?**
It does. The template defines it as the "Estimated time (in months) from when the study opens to enrollment until completion of data analyses." Participant Duration is a different measure: the time each individual participant needs to complete all participant visits.

**Does a generated protocol replace statistical review?**
According to the skill's README, generated protocols do not substitute for professional biostatistician review, FDA Pre-Submission meetings or legal review.